Standard pricing and no per-request choice of inference location: those are the terms for Claude models that predate Claude 4.6. When a developer points a working Claude Opus 4.6 request at an older model and starts receiving a 400 error, one field to check is `inference_geo`. This data residency parameter, which picks US-only or global inference, is accepted only by Claude 4.6 and later models, and including it for an earlier model makes the API reject the call.